**Q: In our patent case the parties disagree about what a key claim term means. Does the claim chart tool pick a meaning for us? And what about civil cases, where the elements vary by jurisdiction?**

It decides neither question. The `/claim-chart` skill in Anthropic's claude-for-legal `litigation-legal` plugin states that it does not decide claim construction in patent matters or the controlling elements in civil matters. For patents, it flags the disputed terms and charts under stated assumptions, recording the disputed terms and assumed constructions on a `_constructions` sheet. For civil claims, it flags the baseline elements, which come from `references/element-templates.md`, and confirms the controlling pattern instruction or statute with the user before mapping. The template library is only a baseline, and the controlling instruction or statute governs.